Claude Tag's answers in an IT help channel should be spot-checked during the first weeks of use. The owner, the person who decides on the channel's requests, reads some of Claude's answers and opens the linked article to compare each one with the policy. Where an answer does not match, the owner corrects Claude in that thread. Claude Tag is the Anthropic product that lets Claude work in a channel as @Claude.